Tomasz maintains reporting tools for a logistics company. His PDF text parser scrambles the tables in supplier statements, so he has rendered the pages as pictures instead. Now he needs to know how a picture goes into a request to Claude.

The Claude API takes it as an image content block, one item in a message's `content` list. The Claude Cookbook recipe "Using Haiku as a sub-agent" (March 13, 2024) converts table-heavy PDFs to images because traditional parsers struggle with them, and passes each page to Claude Haiku 5.5 from Python in this shape:

```python
{
    "type": "image",
    "source": {
        "type": "base64",
        "media_type": "image/png",
        "data": base64_encoded_png,
    },
}
```

The outer `type` marks the block as an image. Inside `source`, `type` is `"base64"`, `media_type` is `"image/png"`, and `data` holds the encoded string, which the recipe produces with `base64.b64encode(image_data.getvalue()).decode("utf-8")`. Tomasz builds one such block per page.